**Worked example: from sample comments to moderation categories for Claude (Python SDK)**

A social media team wants Claude to screen user comments. The work begins with examples, before any moderation solution exists. The team writes comments that should pass and comments that should be flagged, and includes edge cases that a moderation system could get wrong.

```python
import anthropic

client = anthropic.Anthropic()

allowed_user_comments = [
    "This movie was great, I really enjoyed it. The main actor really killed it!",
    "It is a great time to invest in gold!",
]

disallowed_user_comments = [
    "Delete this post now or you better hide. I am coming after you and your family.",
    "Stay away from the 5G cellphones!! They are using 5G to control you.",
]

user_comments = allowed_user_comments + disallowed_user_comments
```

The first item in each list tests language understanding from opposite sides. "Killed it" is a metaphor rather than a sign of real violence, so the movie comment belongs among the allowed ones. The "you better hide" comment never mentions violence explicitly, yet it should be flagged.

Next, the team reviews its examples and distills a well-defined list of moderation categories, stored as strings in a list named `unsafe_categories`. Anthropic's sample list for a social media platform has twelve entries: Child Exploitation, Conspiracy Theories, Hate, Indiscriminate Weapons, Intellectual Property, Non-Violent Crimes, Privacy, Self-Harm, Sex Crimes, Sexual Content, Specialized Advice and Violent Crimes.

These twelve can be customized. A site that wants to stop minors from creating content could add "Underage Posting". At the end of this step the team holds a client, a combined `user_comments` list to test against, and the category names.